**Q: So my agent was offline for ages, and I'm pretty sure its saved position is older than what the upstream system keeps. What error do I catch on the MCP push stream when that happens?**

There isn't one to catch. The MCP Events extension (SEP-3415, created 2026-10-05) does not treat a gap as an error. If the cursor (the opaque, server-defined resume position) has fallen outside the upstream's retention window, the server sends a fresh `notifications/events/active` on the `events/stream` stream with `truncated: true` and a new cursor, then carries on delivering:

```json
{"jsonrpc":"2.0","method":"notifications/events/active","params":{"cursor":"historyId_99850","truncated":true,"heartbeatMs":15000,"_meta":{"io.modelcontextprotocol/subscriptionId":1}}}
```

Watch the `truncated` flag on `active` messages: `true` tells you events were skipped.